Creating a user profile on the Claude API carries no requirement to disclose who the end customer is, and neither does using one. An end customer is a customer who uses Claude through an organization's product or platform, and the profile lets Anthropic tell that customer's traffic apart from other traffic. Anthropic assigns the profile an opaque ID, and the organization does not need to share identifying information for the profile to be created or used.